# Briefing: the ledger behind openshell-policy stops

**Subject.** The openshell-policy reference in anthropics/claude-quickstarts holds Claude Managed Agents sessions to a network policy in OpenShell sandboxes. Its stop mechanism depends on one file, the ledger.

**What it holds.** A stop is itself a ledger entry, scoped to a single session, to all sessions of an agent, environment or profile (a kind of agent), or to everything. `agentpolicy stop` writes it before touching any sandbox. The dispatcher consults it through `agentpolicy stopped` ahead of every create, reuse or restart, and the proposal decider `grow` skips covered sessions.

Three more entry types follow from a stop:

- `halt`, one per step taken. Steps fail independently and nothing retries them; the command exits non-zero and lists the failures, but the stop holds even with no gateway reachable.
- `refused`, one per refusal, naming the session's environment. `agentpolicy resume` relies on these to find sessions, since listing work items is the worker's route.
- `release`, one per step as `resume` force-stops work items still `stopping` and sends `user.interrupt`.

**How it can fail.**

- *Unwritable ledger.* With a full disk the steps still run, but the command reports the stop as not recorded, so the dispatcher would serve those sessions again.
- *Wrong ledger.* Defaults would put a stop in a ledger that no dispatcher reads, so every command refuses to run without a config file. `stop`, `resume` and `status` print the ledger's path.
- *Missing ledger.* Absence reads as "nothing is stopped", because a new host looks the same.

**Operator rule.** Never rotate or move the file. The project's ARCHITECTURE.md names the real fix, a separate store for stops that fails closed once it has existed, as an open point.